**I'm new to PDF Tools. What can I do inside its viewer?**

The interactive viewer in PDF Tools, a Claude marketplace plugin for Claude Desktop and other local MCP hosts, covers everyday reading: page navigation, zoom, search, text selection and fullscreen. When a document has form fields, a sidebar lists them along with their fill status. The viewer also includes visual page management, so you can reorder, rotate and remove pages before you save. From the same viewer you can switch into Sign mode to work with signature and date zones on the PDF.